To save money, a hiking-route app's cleanup job force-destroys each sandbox ten seconds after a conversation closes. Some trail notes written near the end never turn up in later chats.

The job may be cutting off the final sync. In Claude Managed Agents (beta), a self-hosted worker runs one last memory store sync when the session ends, or when the session has stayed idle for the worker's idle limit. That limit is 60 seconds by default and can be changed.

The final sync can itself take up to 60 seconds. Changes not uploaded by then are lost, and afterward the worker removes the store directories it created. A worker killed earlier runs no teardown, so its unsynced edits are lost too. The cleanup job should let the worker finish with the session before it destroys the sandbox.